**Q: Which files come out of a tau2-bench sweep with the eval-audit-and-sweep skill?**

There are two stages. The skill, part of Anthropic's "Picking the Right Model" workshop, tells Claude to write one `sweep_results_<trial>.json` per trial, where a trial is an independent rerun. A separate script, `plot.py`, then globs those files, averages them and emits four outputs:

- `sweep_tokens.png`
- `sweep_cost.png`
- `sweep_latency.png`
- `sweep_report.html`

The outputs follow the encoding given in section 3 of `sweep.md`, the skill's generic reference for the grid, instrumentation and plotting of a sweep across models and inference parameters.